Priya has been asked to add shared browsing to her company's web app through Zoom, and before reading the whole documentation tree she wants to know which features exist beyond the basic connection. The partner-built Zoom plugin in Anthropic's knowledge-work-plugins GitHub repository addresses this. It is a Claude plugin for planning, building and debugging Zoom integrations, and its `cobrowse-sdk` skill contains a features reference for the Zoom Cobrowse SDK.

That reference describes the SDK as having features for privacy, collaboration and customization, and it covers four areas: annotations, privacy masking, Bring Your Own PIN (BYOP) and session control. Priya can find the file at `partner-built/zoom-plugin/skills/cobrowse-sdk/references/features-official.md`. It also links to Zoom's feature documentation at https://developers.zoom.us/docs/cobrowse-sdk/add-features/.